**Experiment plan: does an advisor help our agents?**

*Purpose.* Claude's advisor tool (beta, header `advisor-tool-2026-03-01`) lets an executor model consult a higher-intelligence advisor model mid-generation. Outcomes are task-dependent, so we will measure cost and quality on our own workloads.

*Included workloads.* A dependency-upgrade coding agent on `claude-sonnet-4-6` and a multistep report-gathering pipeline on `claude-haiku-4-5-20251001`. Both are supported models. The tool covers the Fable, Mythos, Opus, Sonnet and Haiku families, and among 4.x models it also supports `claude-opus-4-8`, `claude-opus-4-7` and `claude-opus-4-6`. Before each run we confirm that the chosen executor and advisor form a valid pair, because support for each model separately is not enough.

*Excluded workloads.* The glossary lookup bot is single-turn Q&A with nothing to plan. The playground only passes requests through to whichever model the user picks, so users already set their own cost and quality tradeoff. The proof checker needs the advisor model's full capability on every turn. All three are weaker fits for the tool.

*Arms and expectations.*

| Executor | Advisor | Expectation |
| --- | --- | --- |
| Sonnet, complex tasks | Opus | Total cost similar or lower |
| Sonnet, complex tasks | Claude Fable 5.2 | Largest quality lift |
| Haiku | Opus | Above Haiku-alone cost, below a larger executor |
| Haiku | Fable | Above Haiku-alone cost, below a larger executor |

*Baselines.* Each executor also runs without an advisor. For the Haiku pipeline we add a run with a larger executor, so that the cost of the advisor arms can be compared in both directions.